**Q: Why would a legal chart be a security risk? Surely standard CSV quoting handles any odd characters in the evidence.**

According to the `/claim-chart` skill in Anthropic's claude-for-legal Litigation Counsel plugin, it does not: RFC 4180 quoting alone fails because the leading `=` is still interpreted. The charts quote evidence verbatim, and some of it comes from adversarial origins: opposing counsel's contentions, competitor product manuals, third-party prior art, scraped web pages, deposition transcripts and discovery productions. That text can contain strings that a spreadsheet executes as formulas:

```
=HYPERLINK(...)
=cmd|...!A1
+WEBSERVICE(...)
```

The skill warns that this turns the chart into a vector for data exfiltration or remote code execution (RCE) when an attorney opens it. Its remedy is to prefix such cell values with a single apostrophe.